**I never set a `thinking` parameter, yet my Claude Haiku 5.5 responses include thinking blocks. Isn't thinking opt-in?**

It is opt-in on older models such as Claude Haiku 4.5, but not on Claude Haiku 5.5. Four models have thinking on by default in the Messages API:

- Claude Haiku 5.5 (`claude-haiku-5-5`)
- Claude Sonnet 5.5 (`claude-sonnet-5-5`)
- Claude Opus 5 (`claude-opus-5`)
- Claude Sonnet 5 (`claude-sonnet-5`)

When a request to one of them leaves out `thinking`, the model uses adaptive thinking, meaning Claude determines when and how much to think. That explains the blocks you see.

These four differ from always-on models like Claude Opus 5.6 because they offer an off setting. On Claude Haiku 5.5, send `thinking: {"type": "disabled"}` at `high` effort or below.